**Partial variants in hill-climb reports**

A partial variant is a round's version of the app whose eval cases have not all finished when the `/claude-api hillclimb` report is built. Its row shows scores drawn from only the cases that have landed. The two builders in the claude-api skill reveal this differently. The full viewer, `build-report.mjs`, attaches a badge marking a partial `N/M cases` run. The lite builder, `build-report-lite.mjs`, adds no badge and simply shows a lower case count. A report in either state should not be published.